A record of when Anthropic personnel access covered data comes with every Claude Platform workspace that has Enterprise Frontier Safeguards (EFS) on. The record can be empty at first, with a gap of as much as 2 hours after activation in which nothing might be logged. The feature behind it is Access Transparency, and once EFS has activated it for a workspace, it can't be turned off there.